**A silent stream while a Python tool receives a long document**

Minutes can pass with no stream events when Claude writes a very large tool argument, because the Claude API buffers each parameter by default; a 20K-token parameter produces a multi-minute gap. In a Python application that uses the beta tool runner with streaming on, the fix goes on the decorator of the tool function. Writing `@beta_tool(eager_input_streaming=True)` makes the first fragment arrive immediately. Input delivered this way can be truncated or malformed, so the client has to be able to handle invalid JSON.

```python
@beta_tool(eager_input_streaming=True)
def write_file(path: str, contents: str) -> str:
    ...
```